A script that hands AWS credentials to Claude Code for Amazon Bedrock may print JSON shaped like `aws sts` output or the flat JSON that `aws configure export-credentials` produces, and either one works. Those exported credentials are scoped to Claude Code's own Bedrock client, while any shell command Claude executes can still see the ambient AWS credentials. This is how Claude Code treats the output of the command configured in `awsCredentialExport`.